The Ticket Tailor plugin for Claude includes a group of bundle tools and a group of check-in tools for use with a Ticket Tailor box office account. Its bundle tools are `bundle_create`, `bundle_update` and `bundle_delete`, named for creating, updating and deleting a bundle. Its check-in tools are `check_in_create`, in the singular, and `check_ins_get`, in the plural.